**I heard that the reporting part of the Claude Code ROI Measurement Guide ties in with Linear. Is that right, and is there an example of the output?**

That is right on the first point, and yes on the second. The automated reporting in the Claude Code ROI Measurement Guide (GitHub repository anthropics/claude-code-monitoring-guide) integrates with Linear to produce productivity reports. Two files in the repository relate to it. `report-generation-prompt.md` is a prompt template for generating the productivity reports, and `sample-report-output.md` shows example automated reports. To see what a finished report looks like, open the sample file; to generate your own, start from the prompt template.